# Decision guide: Windows computers under a Claude Code sandboxing policy

Claude Code's Bash sandboxing, the operating-system limit on where Claude's shell commands write and what they connect to, works on Windows only inside WSL2. A managed policy with both `sandbox.enabled` and `sandbox.failIfUnavailable` set to `true` makes Claude Code exit at startup on native Windows, so the Windows question has to be settled before the policy goes out.

**Do you use server-managed settings?** Move Windows developers to WSL2. Server-managed settings reach native Windows computers as well as the others.

**Do you want Windows developers sandboxed?** Have them install Claude Code in WSL2 and then prepare that setup. WSL2, like Linux, needs `bubblewrap` and `socat`, and the same two keys cause a startup exit if either package is absent. When the policy is deployed on Windows, Claude Code in WSL2 reads it once `wslInheritsWindowsSettings` is `true`. That key belongs in the HKLM registry or the Windows managed settings file.

**Can Windows be left out?** Deliver the policy to macOS and Linux computers only, using MDM or a `managed-settings.json` file.

**What about relaxing `failIfUnavailable`?** Setting it to `false` or removing it lets Claude Code start on native Windows, but commands there cannot be sandboxed:

- The Bash tool runs its commands unsandboxed.
- The PowerShell tool runs no commands, apart from some excluded commands, if `sandbox.allowUnsandboxedCommands` is also `false`.

The second effect matters on computers without Git for Windows, because on most of them PowerShell is the only shell Claude has.